**Getting Claude Sonnet 5.5 to check current details with its search tool**

A product may provide a search tool and still see Claude Sonnet 5.5 reply from what it learned in training. After removing any wording that discourages tool use, the developer can ask for searches directly, covering both changeable specifics and researched work. The text to add to the system prompt is: "Use the search tool to check specifics that may have changed since your training, such as what is allowed, required, or charged, even when you feel confident. For researched work such as a report or a comparison, gather current sources rather than writing from your training knowledge."